A museum's cataloging tool asks Claude Opus 5.5 to describe artifacts in a fixed JSON shape and writes the result directly to a database. The museum's organization on Claude Platform manages its own encryption keys, and the curator's developer plans an upgrade to Claude Fable 5.2.

The guaranteed shape comes from structured outputs. In an organization with customer-managed encryption keys (CMEK), Claude Opus 5.5 supports that feature and Claude Fable 5.2 doesn't. The upgrade therefore needs three code changes for every request that moves:

- Remove `strict: true`.
- Remove `output_config.format`.
- Validate the output in the cataloging tool's own code before it reaches the database.

Requests that remain on Claude Opus 5.5 can keep using structured outputs in the same CMEK organization.